**Cutting the 5 to 6 minute wait on an unanswered stream**

By default, Claude Code can spend 5 to 6 minutes on the first attempt of a streaming request that gets no answer. Teams running a Claude apps gateway can bring the retry forward by capping how long that first attempt waits for response headers. The cap is called a first-byte deadline and takes effect on each developer's machine, which must run Claude Code v2.1.307 or later. The variable that sets it is `CLAUDE_STREAM_FIRST_BYTE_TIMEOUT_MS`.